**I never set a permission policy. What happens when the agent runs a shell command?**

*My cloud environment in Claude Managed Agents uses `unrestricted` networking because the targets vary per task.*

The command simply runs. A permission policy controls whether a tool call waits for approval, and the default for the agent toolset in Claude Managed Agents (beta) is `always_allow`. `bash` commands therefore execute without approval, and nothing pauses the requests they send to external sites.

With `unrestricted` networking, those requests can go to any host outside a general safety blocklist. Two mitigations are worth considering: change the `bash` tool's permission policy to `always_ask` or `auto`, and watch the session's events to follow what the agent is doing.